**The `reply` tool in a Claude Code channel**

`reply` is the tool that the TypeScript sample channel `webhook.ts` offers so Claude can send a message out of a Claude Code session. A `ListToolsRequestSchema` handler advertises it with two required strings, `chat_id` and `text`. A `CallToolRequestSchema` handler passes the message to the file's outbound `send()` function, returns `sent`, and throws on any other tool name. Channels (event-pushing MCP servers) are in research preview and need explicit enablement for Team and Enterprise.

```ts
mcp.setRequestHandler(CallToolRequestSchema, async req => {
  if (req.params.name === 'reply') {
    const { chat_id, text } = req.params.arguments as { chat_id: string; text: string }
    send(`Reply to ${chat_id}: ${text}`)
    return { content: [{ type: 'text', text: 'sent' }] }
  }
  throw new Error(`unknown tool: ${req.params.name}`)
})
```